Supplementing Claude's knowledge with outside data, a technique called retrieval augmented generation, is shown in anthropics/claude-cookbooks for two kinds of data source. A vector database is covered in `third_party/Pinecone/rag_using_pinecone.ipynb`, which uses Pinecone, and web pages are covered in `misc/read_web_pages_with_haiku.ipynb`. Next to these stands a guide on creating embeddings with Voyage AI. The Claude Cookbooks README collects this material under Third-Party Integrations.